To make Claude Code run your own command at a given lifecycle point, decide three things: which event should trigger it, whether it should apply only to certain tools, and what command should execute. The tool restriction is expressed as a matcher, for instance "Edit|Write", and you may leave it out. Those choices together form a hook, and you write them by hand into Claude Code's settings.json.